**Server-side fallback on the Claude API**

Server-side fallback is a beta feature of the Claude Messages API that takes a refused request and runs it again on a different model. The retry happens within the API call that the app already made. As a result, the end user receives an answer after a single round trip, and the application contains no retry logic for the refusal. The response identifies which model produced the answer, so the app can tell who replied.